While drafting a newsletter in Claude Docs, a librarian named Howard types without looking away from the screen and reaches for the mouse only when he wants to style a phrase. He would rather pick from the buttons than memorize a shortcut for every style.

The formatting toolbar works from the keyboard. Howard selects the text first and then presses Cmd+F6 on a Mac or Ctrl+F6 on Windows. Inside the toolbar, the Left arrow and Right arrow move between buttons, while Home and End go to the first and last. Return (Enter on Windows) or Space uses the button he's on. For a button with a drop-down, the Down arrow opens it. When he wants to keep writing, either Escape or Tab takes him back to the text.